**Fetching more rows per request**

At a retailer with thousands of staff, a platform engineer pulls per-member Claude artifact counts every night. The job receives 100 rows at a time and makes a long chain of requests, and he wants fewer round trips.

The `limit` parameter of the Claude API's `GET /v1/organizations/analytics/artifacts` (Get Artifact Activity) sets the maximum number of rows to return. It accepts 1 to 1000 and defaults to 100, which explains what he sees. It acts as the page size only when `group_by[]` multiplies the cube, the table of counts per artifact type and shared status. An ungrouped cube is finite and comes back in full. Since his query groups by `user_id`, raising `limit` to 1000 enlarges each page:

```bash
curl -G https://api.anthropic.com/v1/organizations/analytics/artifacts \
    -H 'anthropic-version: 2026-10-21' \
    -H "Authorization: Bearer $ANTHROPIC_API_KEY" \
    -d 'date=2026-09-01' \
    -d 'group_by[]=user_id' \
    -d 'limit=1000'
```